Even a trailing slash counts when you register an Idira Secure Workload Access (SWA) trust domain as a federation issuer for the Claude API. First confirm that the `iss` claim of the JWT-SVID (the token SWA issues to the workload) is the trust domain's issuer URL, then copy it character for character into `issuer_url`. That correction is the fix when the Claude Console's Authentication events tab explains a `401` from a Workload Identity Federation exchange with the reason `jwt_issuer_mismatch`.